**Counting back so the kept part opens with the user**

Counting backward through a history that alternates question and reply and ends on a reply, four messages cover two complete exchanges and land on a `user` message. Anthropic's Python example for the Claude API relies on this when it decides what to leave out of a summary. One turn equals a `user` message plus its assistant reply, so two kept turns mean four kept entries:

```python
split = -2 * KEEP_TURNS
```

`KEEP_TURNS` is set to 2 in this example of keep-tail compaction (beta header `compact-2026-09-04`).